**`user.message` as the control for workflow runs**

`user.message` is how a client stops or continues workflow runs in Claude Managed Agents (beta). A workflow run is the background execution of a program the agent wrote, and you steer it by asking the agent. Ask it to stop its runs, and each stopped run ends with `result` `{"type": "stopped"}`. Ask it to continue them after an interrupt, since the runs might be waiting for exactly that message.

A stop request in Python:

```python
client.beta.sessions.events.send(
    session_id,
    events=[
        {
            "type": "user.message",
            "content": [{"type": "text", "text": "Stop your workflow runs."}],
        },
    ],
)
```